A podcast studio asks its developer for a crew of specialists: a researcher, a script drafter and a show-notes writer. They handle one episode at a time, so the developer assumes that workflows should be switched off, as for a question-answering bot.

In Claude Managed Agents (beta), that assumption is wrong. Dynamic workflows let an agent start a run that handles work with many pieces. Setting `workflows: {"type": "disabled"}` is a narrow exception for one agent that delegates a single question's reading to copies of itself. A team of helpers or specialists that the user asks for is a team, and it keeps workflows on even when it works on one item at a time.

The studio's coordinator, the agent that delegates to the specialists, therefore gets `"workflows": {"type": "enabled"}` in its `multiagent` block, plus a `system` prompt line saying when to start a workflow run.